# Design note: a schedule board for Managed Agents deployments on AWS and Google Cloud

**Goal.** An operations team wants one screen that shows when its Managed Agents (beta) deployments last ran and when they run next. Some deployments live on Claude Platform on AWS and others on Google Cloud (Anthropic managed). Both are read with List Deployments, a `GET` request.

**Connection settings.** Each platform gets its own adapter. Both adapters send `anthropic-version: 2026-10-21` and `anthropic-beta: managed-agents-2026-04-01`.

- *AWS adapter.* The URL is `https://aws-external-anthropic.$AWS_REGION.api.aws/v1/deployments`. In curl, signing uses `--aws-sigv4 "aws:amz:$AWS_REGION:aws-external-anthropic"` together with `--user "$AWS_ACCESS_KEY_ID:$AWS_SECRET_ACCESS_KEY"`. Two more headers follow: `x-amz-security-token: $AWS_SESSION_TOKEN` and `anthropic-workspace-id: $ANTHROPIC_AWS_WORKSPACE_ID`.
- *Google Cloud adapter.* The URL is `https://claude.googleapis.com/v1/projects/$ANTHROPIC_GOOGLE_CLOUD_PROJECT/locations/global/workspaces/$ANTHROPIC_GOOGLE_CLOUD_WORKSPACE_ID/invoke/v1/deployments`. Authentication is the header `Authorization: Bearer $(gcloud auth application-default print-access-token)`.

**Columns.** The board draws on the `schedule` object as it appears in the example response:

| Column | Field | Example value |
|---|---|---|
| Kind | `type` | `cron` |
| Rule | `expression` | `0 9 * * 1-5` |
| Zone | `timezone` | `America/Los_Angeles` |
| Last run | `last_run_at` | `2026-03-16T16:00:09Z` |
| Next runs | `upcoming_runs_at` | an array that starts with `2026-03-17T16:00:00Z` |

**Date picker.** A "created between" control maps to two optional date-time query parameters. The start goes to `created_at[gte]`, which keeps deployments created at or after that time. The end goes to `created_at[lte]`, which keeps those created at or before it. Both limits are inclusive, and the label should say so. These parameters act on creation time, so any sorting by run time happens in the board itself.